`text()` returns a downloaded Claude Files API file as text, and its sibling `read()` returns the same kind of download as bytes. Both belong to the object that `client.files.download(...)` gives back in the Anthropic Python SDK, and both are methods rather than attributes, so the parentheses are required.

```python
file_content = client.files.download("file_011CNha8iCJcU1wXNR6q4V8w")
print(file_content.text())
```

Downloads work only for files created by the code execution tool or skills. The Files API, out of beta from SDK 0.124.0 with no header needed, is not offered on Amazon Bedrock or Google Vertex AI.